**Q: Can one Claude Code self-hosted runner handle multiple sessions, and could two people's code end up on it together?**

A runner, the program inside your network that executes cloud sessions, can run several at once, up to its configured capacity. Each session is its own Claude Code process.

All of those sessions belong to the same owner. A runner serves one owner at a time and locks to that owner when it claims its first session, so checked-out code never mixes between owners. Spare capacity on a locked runner therefore doesn't go to a different owner's session. This applies to Claude Code self-hosted environments, which are in public beta for Team and Enterprise organizations.